**Logging out of Claude Code to clear a persistent keychain failure**

Logging out of Claude Code has a side effect: it also signs you out of MCP servers and plugins. It is the fallback on a Mac when a claude.ai login still won't save after you have unlocked the keychain and tried again. Use either `/logout` or the shell command below, then log in once more.

```bash
claude auth logout
```

This advice belongs to the message `Couldn't save your login. Some saved sign-ins can't be read from your Mac's keychain.`